**How to Build Out Sources for the Enterprise Search Plugin**

Enterprise Search, a Claude marketplace plugin, handles a company's tools as a single knowledge base. One query can reach chat, email, cloud storage, wikis, project management, CRM and ticketing at the same time. The plugin's listing calls the connected tools MCP sources and says, "The more MCP sources you connect, the more complete your results." Steps 1 and 2 below follow the order that the listing recommends, and steps 3 and 4 cover using what is connected.

**Step 1: Connect the starting three.** Begin with chat, email and cloud storage.

**Step 2: Add further tools as needed.** The wiki, the project tracker and the CRM come next. The listing presents these as additions to make when they are needed, so they do not have to be connected at the start.

**Step 3: Read the supporting detail in each answer.** Answers carry source attribution, which shows where the information came from. They also carry confidence scoring, which rests on two factors: freshness and authority.

**Step 4: Generate summaries.** Run the `/digest` command for a daily or weekly activity summary:

```
/digest
```

The summary groups activity by topic and highlights both decisions and action items.